PHP developers calling `$client->beta->skills` on Claude PHP SDK 0.45.0 or later find that the two version-related response types have no `Beta` prefix: they are `SkillVersion` and `DeletedSkillVersion`. Other SDK languages, on their releases that have stopped sending the `skills-2025-10-02` header, name those types `BetaSkillVersion` and `BetaDeletedSkillVersion`. In either case the response shapes match the non-beta Skills namespace. The remaining two beta-namespace types, for a Skill and a deleted Skill, are `BetaSkill` and `BetaDeletedSkill`.